Before routing a request, a server can change how it reads the target: ignoring letter case, decoding it, or removing `;` parameters, repeated slashes, or dot segments. A rule that compares against the encoded text can therefore miss what the server acts on. One safe design lists the permitted targets and blocks all others. The other compares against the server's routing form and blocks paths that remain encoded after a single decode. Both are designs for the request hook, the executable to which the self-hosted Agent Proxy in Claude Code gives each path and query in percent-encoded form.